**One AWS client was already using a bearer token; six change**

Java developers who set `apiKey` on the `AwsBackend` builder see no header change when moving to Claude API version `2026-10-21`, since that key went out as a bearer token before. In six other Anthropic SDKs, the AWS client's API key option and the `ANTHROPIC_AWS_API_KEY` variable now travel as `Authorization: Bearer <key>`:

- Python: `AnthropicAWS`
- TypeScript: `@anthropic-ai/aws-sdk`
- C#: `AwsClientOptions`, in the `Anthropic.Aws` release that depends on v13
- Go: `aws.ClientConfig`
- PHP: `Anthropic\Aws\Client`
- Ruby: `Anthropic::AWSClient`